**How to report logs and progress from a tool in the Python MCP SDK**

These steps add live feedback to a long-running tool on a Model Context Protocol (MCP) server written with the Python MCP SDK.

1. Write the tool as an async function and give it a `context: Context` parameter. The context object is supplied to tool functions automatically, and its methods send information back to the client while the tool is still executing.
2. Before a slow step, send a log message with `context.info()`. The call takes the text of the message, as in `await context.info("About to do research...")`.
3. Update progress with `context.report_progress()`, passing the current value first and the total second. The call `await context.report_progress(20, 100)` reports 20 out of 100.
4. Repeat both calls between the stages of the work, awaiting each one, and return the result as usual.

The finished tool looks like this, where `do_research` and `generate_report` stand for the tool's own slow helper functions:

```python
@mcp.tool(
    name="research",
    description="Research a given topic"
)
async def research(
    topic: str = Field(description="Topic to research"),
    *,
    context: Context
):
    await context.info("About to do research...")
    await context.report_progress(20, 100)
    sources = await do_research(topic)

    await context.info("Writing report...")
    await context.report_progress(70, 100)
    results = await generate_report(sources)

    return results
```

Notice where the notifications sit. The first pair goes out before `do_research` starts, announcing the research stage at 20 of 100. The second pair goes out once the sources are in hand and before `generate_report` begins, changing the status to "Writing report..." and moving progress to 70 of 100. Four notifications therefore reach the client ahead of the final return value.